**What triggers `organization_media_urls_disabled` on the Messages API**

`organization_media_urls_disabled` appears when two conditions meet in a Claude Messages API call. First, an organization admin has switched off **Allow images and PDFs by URL** in the Claude Console. Second, the call contains an image or PDF whose source type is `url`, meaning a link to a file hosted online. The switch does not touch the other two source types. Embedding the file as base64 data still works, and so does referencing a `file_id` returned by the Files API.